**Q: Our router moves one conversation between two Claude models, and each already has its own system prompt and tool list. How do I handle those conversations during a release?**

Keep each model's last version of `system` and `tools`. One gap remains. On the Claude API, a replayed `thinking` block first meets the model check (can this model read blocks from the model that produced it?) and then the prefix check (is the conversation before the block unchanged?). Where one model runs the prefix check on the other model's blocks, the per-model setup still fails. On that model's requests, set `prefix_mismatch_behavior` to `"drop_block"`. That value needs `adaptive` thinking; without it, move to one shared `system` and `tools` and delete all earlier thinking once.